The word `None` has appeared in a community theater's props checklist, exactly where a cut prop used to be listed. The stage manager's assistant runs `claude-sonnet-5-6` with the Claude API's memory tool, and the developer's Python handler converted an absent value to text. The request looked like this:

```json
{
  "command": "str_replace",
  "path": "/memories/props.txt",
  "old_str": "- Brass lantern\n"
}
```

Nothing is wrong with that call. In `str_replace`, `new_str` is optional, and omitting it means that `old_str` is deleted with no replacement. The handler, which the application supplies because the tool is client-side, should fall back to an empty string. With `tool_input` as the `input` of the `tool_use` block and `content` as the file's text, already checked to contain exactly one match:

```python
new_str = tool_input.get("new_str", "")
content = content.replace(tool_input["old_str"], new_str)
```

Success returns `"The memory file has been edited."` plus a line-numbered snippet.